# Rollout checklist: standardizing Claude Code across a team

A team lead wants every developer to install the same plugin, use a common output style, see a startup notice and stay inside the sandbox. Each box names the Claude Code feature involved and the release that introduced it.

- [ ] **Point at a branch or tag.** Git-based plugins and marketplaces accept fragment syntax, as in `owner/repo#branch`. A plugin extends Claude Code, and a marketplace is where plugins are installed from. Branch and tag support dates from version 2.0.28 (October 27, 2025).

- [ ] **Ship the output style in the plugin.** Sharing and installing output styles through plugins became possible in version 2.0.41 (November 14, 2025).

- [ ] **Decide on `keep-coding-instructions`.** This option goes in an output style's frontmatter and was added in version 2.0.37 (November 11, 2025).

- [ ] **Write the startup notice.** Announcements shown when Claude Code starts come from the `companyAnnouncements` setting, added in version 2.0.32 (November 4, 2025).

- [ ] **Close the sandbox escape hatch.** The `allowUnsandboxedCommands` sandbox setting, from version 2.0.30 (October 30, 2025), can disable the dangerouslyDisableSandbox escape hatch at policy level. Sandbox mode for the BashTool was released for Linux and Mac in version 2.0.24 (October 20, 2025).

- [ ] **Verify versions.** Ask each developer to run `claude --version`. The most recent feature on this list is plugin-delivered output styles, so 2.0.41 is the earliest version that covers every box.